On Monday a sales manager has two questions. He wants to know how busy his reps were last month, and he wants to know whether a new outbound play produced any deals. With the Common Room plugin for Claude, these go to two different skills.

The deal question belongs to the roi-attribution skill. Its description lists what it is for: ROI, attribution, "did Common Room source or influence this pipeline", the impact of a play or a rep on deals, and QBR/EBR value reports. Each of these connects rep activity in Common Room to Salesforce outcomes. The question about how busy the reps were involves activity only, and the roi-attribution skill directs activity-only questions to the plugin's manager-report skill instead.